**Review of a Draft Proposal for MCP Server Cards**

This is a review of a hypothetical draft intended for the Server Card Working Group, the Model Context Protocol (MCP) group that defines Server Cards, standardized documents used to discover MCP servers. The draft makes four points.

**Point 1: "Alter the initialization handshake so that it delivers the card."**
Remove this. Changes to the MCP initialization handshake are out of scope for the Server Card Working Group, and the same holds for changes to the transport layer.

**Point 2: "Add a scheme for translating card content into several languages."**
Defer this. Internationalization (i18n) of Server Card content stays outside the group's scope until an MCP-wide i18n approach has been defined.

**Point 3: "Design the card format from scratch, without reference to `server.json`."**
Rework this. The format should stay as close as possible to a subset of `server.json`. The Server Card group has to coordinate with the Registry Working Group to avoid divergence, and an independent design works against that aim.

**Point 4: "Ask a lead to approve the technical design."**
Correct the process. Technical design within scope is decided by working group consensus. What the WG Leads can do autonomously is handle meeting logistics and scheduling, prioritize proposals within the group, and triage or close in-scope SEPs (MCP specification proposals). Triage and closure come with a requirement that the rationale be documented. If the author also hopes to become a WG Member, that approval rests with WG Member sponsors.

**Outcome:** drop points 1 and 2 from the draft, align point 3 with `server.json`, and bring the remaining design to the group for consensus.